**Q: I'm writing a validator for tool calls in stored conversations. What are the fields and limits on a `tool_use` block?**

In the Claude Messages API, a block with `type: "tool_use"` has these fields:

- `id`: a string matching `^[a-zA-Z0-9_-]+$`
- `input`: a map
- `name`: a string of 1 to 200 characters
- `cache_control`, `caller` and `toolset_name`: all optional

`toolset_name` applies to the `tool_use` of a toolset member, meaning a tool that belongs to a toolset family, and it names that family. It is 1 to 64 characters long, matches `^[a-zA-Z0-9_-]+$`, and may be `null`.

```json
{"type": "tool_use", "id": "abc_123", "name": "get_weather", "input": {"city": "Oslo"}}
```

Keep the two length limits apart in your validator: 200 for `name` and 64 for `toolset_name`.